**Command, URL or your own code: which MCP connection fits?**

Suppose you want to give a Claude Agent SDK agent external tools through the Model Context Protocol (MCP). Look first at what you have in hand. If the server's maintainers published a launch command like `npx @modelcontextprotocol/server-filesystem`, pick the stdio transport. If they published a web address instead, pick HTTP or SSE. Should the tools be ones you are building in your own application code, the right choice is an SDK MCP server. Checking the server's documentation for its supported transport settles the first two cases.